**Q: My MCP client says `spawn claude ENOENT` when it tries to start `claude mcp serve`. What's broken?**

Your client can't find the `claude` command. Give it the full path to the Claude Code executable. On macOS or Linux, print that path with:

```bash
which claude
```

Copy the result into the `command` field of the server's configuration, in place of the bare `claude`:

```json
{
  "mcpServers": {
    "claude-code": {
      "type": "stdio",
      "command": "/full/path/to/claude",
      "args": ["mcp", "serve"],
      "env": {}
    }
  }
}
```

Here `/full/path/to/claude` is a placeholder for whatever `which claude` printed. The `type`, `args` and `env` fields stay as they were.